A recent graduate joins an investment firm and is surprised that so few colleagues oversee so much money while being held to the standards of a far larger institution. She wonders whether this is common enough that vendors build products for it.

BlueFlame AI serves exactly this group. Anthropic's case study on the company describes the challenge facing alternative investment managers: they need to perform sophisticated financial analysis at institutional scale but operate with lean teams. Henry Lindemann, BlueFlame's COO and co-founder, said the company serves lean organizations, which he called "businesses with institutional expectations." He added, "Some may have 50 people managing a very significant pool of capital." BlueFlame uses Claude to give such teams enterprise-grade analytical capabilities that do not depend on in-house technical expertise.